Procurement at a greenhouse-automation firm has asked engineering whether the crop-advice agents will behave the same on whichever cloud is cheapest. The developer assumed so, since the agent definitions wouldn't change.

For self-hosted Claude Managed Agents, several features depend on the `inference.provider` that answers the server's model calls: `anthropic` (the Claude API), `bedrock`, `vertex`, `foundry` or `gateway` (your own model gateway). Web tools, inference region, model fallback, fast mode and async tools all differ among them, and support can also vary by model and region.

List the features that the agents use and check each against the candidate provider before choosing or switching, because a missing feature doesn't always cause an error. An unsupported `web_fetch`, for example, is dropped with no error. Read the provider's own documentation as well, and if risk detection is planned, check the risk detection availability details.